A Microsoft Defender for Endpoint certificate indicator matches one certificate, not a publisher name. This matters under Defender ASR when allowing the agent helper of Claude Desktop on third-party (3P) on Windows, the signed binary that runs chats, tasks, and Code sessions. An organization that uses certificate indicators needs one for each of these certificates, listed by SHA-1 thumbprint:

- Issued October 2026: `60C2D9C51F09822FFF4F194DE9EEDB67451292D1`
- Issued October 2025: `0D7581D2C51C59DF686C3000C70BF543F9F6C6CB`

Another indicator is needed whenever Anthropic renews its signing certificate.